**`user.custom_tool_result` (Claude Managed Agents, Ruby SDK)**

`user.custom_tool_result` is the event that returns a custom tool's output to a Managed Agents session. Its `custom_tool_use_id` is the id of the `agent.custom_tool_use` event that requested the tool, and its `content` array holds the result, here a single text block. Ruby code posts it with the beta method `send_`.

```ruby
client.beta.sessions.events.send_(
  session.id,
  events: [{
    type: "user.custom_tool_result",
    custom_tool_use_id: "sevt_abc123",
    content: [{type: "text", text: "All 42 tests passed."}]
  }]
)
```